**Q: I can't find a `stop()` or `cancel()` method under `client.beta.sessions.threads` in the Python SDK. How am I meant to halt a single agent in Claude Managed Agents?**

You stop a thread by sending an event to its session. In Managed Agents (beta), each agent of a multiagent session runs in its own session thread, and a `user.interrupt` event that names the thread stops it:

```python
client.beta.sessions.events.send(
    session.id,
    events=[{"type": "user.interrupt", "session_thread_id": thread.id}],
)
```

Notice where each ID goes. The session ID is the first argument to `send`, while the thread ID travels inside the event as `session_thread_id`. If you drop that key, the interrupt applies to all non-archived threads, the primary one too. Naming a thread that belongs to a workflow run stops nothing, and naming a terminated thread returns a 400 error.